**Server-rendered browser information in the Claude Messages API**

What the model learns about open tabs and download changes after a browser toolset member call arrives as text that the server produces. The structured JSON you sent, with its `tab_id`, `title`, `url` and `active` values, stays out of the model's view in raw form. The input for that server-side rendering is the `browser_state` block in your `tool_result` content.